Turning on adaptive thinking does not move a Claude API request onto the beta client in Rust. Although the Rust SDK as a whole is in beta, the call stays `client.messages().create(params).await?` and no `add_beta()` header is involved. The imports are also ordinary: the thinking, display, output and effort types, plus `ContentBlock` for reading the reply, all live in `anthropic::types::messages`. Accepted thinking settings vary by model.

```rust
use anthropic::types::messages::{ThinkingConfigAdaptive, ThinkingDisplayMode};

let params = params
    .thinking(ThinkingConfigAdaptive::new().display(ThinkingDisplayMode::Summarized));
let message = client.messages().create(params).await?;
```